**`/bg` and `claude --bg`**

`/bg` and `claude --bg` are the two Claude Code CLI commands for background sessions. The first acts on a session that already exists and sends it to the background:

```
/bg
```

The second starts a session in the background:

```
claude --bg
```

Anthropic described both commands in its May 11, 2026 announcement of agent view, a research preview screen that lists every session a user has.